**Q: My research agent on Claude Managed Agents keeps pulling in enormous pages from random sites. How do I rein that in?**

Adjust the `web_search` and `web_fetch` tools through their entry in the agent toolset's `configs`. Two settings address your complaint directly: `max_content_tokens` caps how much fetched content comes back, and `allowed_domains` or `blocked_domains` restricts which sites the tools can reach. The same entry holds `user_location`, which localizes search, and `enabled`, which turns a tool on or off.

Check the environment as well. If it uses `limited` networking, its `allowed_hosts` list also applies to both web tools, alongside the toolset's domain settings. Managed Agents is in beta, and the SDK sends the `managed-agents-2026-04-01` header automatically on agent, environment and session calls.